**Is `spire-server entry create` the only way to register a pod?**

Running that command by hand is one way to give a pod the SPIRE registration entry it needs before it can authenticate to the Claude API with Workload Identity Federation. The entry ties the pod's selectors to a SPIFFE ID, its identity URI. Some clusters can express the same entries as Kubernetes custom resources. The condition is that spire-controller-manager is running there, and the resource to write is `ClusterSPIFFEID`.